**Porting old request settings to Claude Haiku 4.5 without losing the watermark**

*Moving a summarizer over to Claude Haiku 4.5 on the Claude API. The old config pins a low temperature and a top_p. We want the summaries watermarked. Keep the config?*

Drop those settings. Anthropic's text watermark, a mark carried by text that supported Claude models generate, is kept on Claude Haiku 4.5 by sending requests with no `temperature`, `top_p`, or `top_k` at all. When any of these sampling parameters has a non-default value, the output might come back without the watermark, so the pinned values are a risk for your summaries.

The same rule holds for Claude Opus 4.6, Claude Sonnet 4.6, Claude Opus 4.5, Claude Sonnet 4.5, and Claude Opus 3.